**Q: Turned on `disableDesktopLocalSessions` in Claude Desktop on 3P. Now nobody can start a Code session anywhere. What did I miss?**

Most likely `sshHostAllowlist`, the key that turns on SSH sessions for listed hosts. With local Code sessions disabled, Code offers only remote environments, and while the allowlist allows no host, Code has nowhere to start a session. Set both keys:

```json
{
  "disableDesktopLocalSessions": true,
  "sshHostAllowlist": ["build.corp.example.com"]
}
```

Watch how you write that list. SSH to `localhost` counts as local, so it stays off. Any other name that points at the user's own device is blocked only by leaving it out of `sshHostAllowlist`.